**Who in our organization can set up a service account for the Claude API, and where is that done? I'm a developer moving an unattended job off a workspace key.**

An organization admin creates it, on the Service accounts page in the Claude Console (`platform.claude.com/keys/service-accounts`). The admin also adds the new service account to the workspace, so tell them which workspace your job uses when you make the request.

A service account key acts as the service account. It works in one workspace, or in the workspaces where the service account's role allows API use, and it stops working when the service account is archived. When you replace a legacy workspace key with a service account key, ask an organization admin to create that key too.